**Q: I typed a long prompt just as my session was moving to the background and it never went through. Is the text gone?**

You can get it back. When a Claude Code session moves to the background with `←`, a prompt or `!` shell command entered at that moment either stops or isn't sent. The same applies to a prompt that was still waiting on hooks.

To recover it, open the session from agent view by selecting its row and pressing `Enter`. At the session's prompt, press `↑` to bring the text back, then send it again. Agent view, the screen listing your background sessions, is a research preview, so its behavior and shortcuts may change.